**Q: Who or what sets off each piece of a Claude Enterprise plugin? Mainly asking about agents, hooks, skills and commands.**

Those four component types have three kinds of trigger: Claude, the member, or an event.

Claude triggers two of them. A skill is a set of instructions and files that Claude loads when a task calls for it. An agent is a helper assistant with its own instructions, and Claude can hand it part of a task.

The member triggers a command, which is a saved prompt. They run it by typing `/` followed by the command's name.

An event triggers a hook. A hook is an action that runs automatically when something occurs in a session, for example before Claude uses a tool, so nobody has to type anything to start it.